A restaurant booking assistant needs Claude to check table availability through the restaurant's own lookup function. The developer is following a tutorial from early 2024 that attaches a beta header to each request. His product runs on the Claude API today and may later move to Amazon Bedrock or Vertex AI, so he wonders whether the capability is still experimental on any of them.

The capability is tool use, which lets Claude work with tools such as his availability lookup. It left beta on May 30, 2024, across the Claude API, Amazon Bedrock, and Vertex AI, and no beta header is required. He can leave the tutorial's tool use header out of his requests. The same out-of-beta status holds on all three platforms that he is considering.